`environment.secretName` is all that the `cma-sandboxes` Helm chart for Claude Managed Agents knows about the environment key: the name of the Secret holding it. The key can therefore live in your own vault, under that vault's audit and rotation. The External Secrets Operator, or a tool like it, writes a Secret of that name into the namespace with the keys `ANTHROPIC_ENVIRONMENT_KEY`, `ANTHROPIC_ENVIRONMENT_ID` and `ANTHROPIC_BASE_URL`. Restart the dispatcher after the key changes, since it reads the key when it starts.